Every environment in a self-hosted Claude Managed Agents installation on Kubernetes needs its sandboxes ended before you swap in a restored database. Sandboxes are managed by the dispatcher, so the dispatcher is stopped first and the sandbox pods are deleted afterward. With the environment's namespace after `-n`, run:

```bash
kubectl -n cma scale deployment cma-dispatcher --replicas=0
kubectl -n cma wait --for=delete pod -l anthropic.com/role=dispatcher \
  --field-selector=status.phase=Running --timeout=2m
kubectl -n cma delete pod -l anthropic.com/role=sandbox
```

The Deployment being scaled down is `cma-dispatcher`, and the wait step times out after `2m`.